**The `PeekMessage` loop for Zoom Video SDK for Windows callbacks**

The `PeekMessage` / `TranslateMessage` / `DispatchMessage` loop below is the message pump that lets Zoom Video SDK for Windows callbacks fire. It sits in the main loop, ahead of the application logic and a `Sleep(10)` call. Console applications, custom main loops, and programs that don't use standard WinMain/WndProc need it added. GUI applications built on WinMain with a standard message loop already have one.

```cpp
while (running) {
    // REQUIRED: Process Windows messages
    MSG msg;
    while (PeekMessage(&msg, NULL, 0, 0, PM_REMOVE)) {
        TranslateMessage(&msg);
        DispatchMessage(&msg);
    }
    
    // Your application logic
    Sleep(10);
}
```